**Q: I assume only the engineers at Anthropic build agents with Claude. Is that right?**

No. According to Anthropic's Enterprise AI Transformation Guide, teams across the company, from Engineering to People Operations, use Claude to build agents. The guide names three things those agents do: they work across long time horizons, they manage in-depth knowledge bases, and they tackle tasks specific to a business function. Anthropic also says the teams build with the same core agentic building blocks, so departments with very different jobs share a common foundation. The guide presents this as part of integrating Claude throughout Anthropic's company operations.